Omar's export shows exactly 20 rows for a Plugin that his manufacturing company, a Claude Enterprise organization, has configured for dozens of groups. The round number makes him suspect that rows are missing.

The Plugins API's List Plugin Installation Settings endpoint returns results in pages. The `limit` query parameter sets the items per page, defaults to `20`, and ranges from `1` to `100`. Each response carries `next_page`, a string or null. Omar passes that token in the `page` query parameter, which has a maximum length of 2048, to get the following page:

```bash
curl "https://api.anthropic.com/v1/organizations/plugins/$PLUGIN_ID/installation_settings?limit=100&page=$NEXT_PAGE" \
    -H 'anthropic-version: 2026-10-21' \
    -H "Authorization: Bearer $ANTHROPIC_API_KEY"
```

He omits `page` on the first request and repeats the call until `next_page` is null.